Dmitri tests Claude Code's sandbox on a new machine and meets two puzzles. A shell command that his PermissionRequest hook rewrote ran outside the sandbox, and on another day a Bash command was refused with a message that the sandbox was off.

Claude Code 2.1.328 accounts for both. When a PermissionRequest hook rewrites a shell command into one that is excluded from the sandbox, that rewritten command now runs outside it.

The refusal reflects a new way of reporting a sandbox that cannot start. Unless `sandbox.failIfUnavailable` is set, the next sandboxed Bash command gets refused, and the refusal states that the sandbox is off for the session. Dmitri's message meant the sandbox had failed to come up on that machine.